A Claude model and effort setting that clears an eval's quality floor by less than the noise bar may simply have been lucky. Accepting it right away would reset c*, the incumbent cost against which the remaining candidates in a cost search are pruned. So the setting is run a second time, and c* stays where it is until that run is done. The model × effort walk states this as its promotion rule: n >= 2 near the floor.